**A metadata edit that Claude hasn't picked up yet**

About five minutes is the wait to plan for after editing a field such as `scopes_supported` on an MCP server that serves as a Claude connector. During that time Claude may keep using the old value. It keeps a global, URL-keyed copy of the server's protected resource metadata, which names the endpoint and its token issuer, along with the authorization-server metadata referenced there. The default staleness window on that copy is roughly five minutes. The behavior is known as discovery caching.